Retiring a bucket that held a Claude workspace's safety data calls for care about order. Once the bucket is out of use, try to delete its storage destination. If that can't be done, leave Anthropic's access in place until you have spoken with your Anthropic account team, no matter how old the stored data is relative to the retention period. There is also a consequence for the workspace itself: without customer-owned storage it is no longer on Enterprise Frontier Safeguards (EFS, in beta), which requires such storage.